**Comparison: workspace behavior on the Claude API and on two cloud platforms**

Organizations on Claude Platform use workspaces to keep projects apart. The table sets the Claude API beside Claude Platform on AWS and Claude Models on Google Cloud (Anthropic managed).

| Question | Claude API | The two cloud platforms |
|---|---|---|
| What selects a request's workspace? | The Developer API key's type and scope. An organization-scoped key sends a workspace ID header on each request. | The request itself, since those key types don't apply. AWS uses the `anthropic-workspace-id` header, and Google Cloud uses the base URL. |
| How are Admin API workspace calls authenticated? | With a Console Admin API key, an `org:admin` access token, or a personal or service account key scoped to the organization (limited to its owner's permissions). | With the platform's own base URL and credentials. |
| Who controls access to a workspace? | Assigned members and workspace roles. | The cloud provider's IAM; no members or workspace roles are assigned. |

Two points need more than a table cell. First, on the Claude API a workspace key, like any key limited to one workspace, cannot manage workspaces or their members, because that work happens at the organization level. Second, prompt caches are isolated by workspace on the Claude API, whereas only some cloud platforms isolate them that way.

The SDK path to the workspace endpoints varies by programming language:

| Language | Namespace |
|---|---|
| Python | `client.organization.workspaces` |
| Java, Rust | `client.organization().workspaces()` |
| C#, Go | `client.Organization.Workspaces` |
| PHP | `$client->organization->workspaces` |

Java and Rust call methods at each step, C# and Go capitalize the names, and PHP uses arrows.